An empty ticket list is normal for a small or newly created HubSpot portal, so it does not count as a broken connection. Only a failure of authentication earns a connector warning under the review-reputation skill in Anthropic's Small Business plugin. The skill's HubSpot pull covers feedback submissions along with tickets that are open or recently closed, and when no tickets come back, the entry is `HubSpot tickets: 0`.